**How the session learns to call local design tools**

For Claude Code to drive a group's installed design and prediction programs, it needs four pieces of information: each tool's GPU memory requirement, the location of the weights, the way each tool is invoked, and the place where GPU work runs. The user puts these on a single page, and the session reads that page before anything else and builds all of its tool calls from it. In the Binder Gauntlet skill from `anthropics/life-sciences`, the page is `TOOLS.md`, started from a provided example:

```bash
cp ~/life-sciences/binder-gauntlet/TOOLS.md.example TOOLS.md
```